Quality assurance delays fell by 30-40% at a Korean home shopping operator, Anthropic reports in its enterprise AI transformation guide for retail. Product launch timelines were reduced across categories, and partners have 24/7 support, with satisfaction scores that increased. These outcomes are reported for Lotte Homeshopping and its deployment of Moni, an AI assistant powered by Claude.